Anthropic's AI-native SDLC playbook (August 21, 2026) recommends a setup sequence for Claude Security, its hosted codebase scanning service. The security lead connects the repositories and organizes them into projects by repo, service or team, so ownership of findings is clear. A first full scan covers the most critical repositories, including ones scanned before by other tools or earlier models, and serves as the baseline; it will likely surface findings in code considered clean. Each project then gets a schedule. Weekly is a sensible default for actively developed services, and scans of large or mixed repositories can be scoped to a directory or branch.